Credential archival in Claude Managed Agents (beta) has its own endpoint, nested under the vault that owns the credential:

```
POST /v1/vaults/{id}/credentials/{cred_id}/archive
```

Here `{id}` identifies the vault, which is an end user's collection of credentials, and `{cred_id}` identifies the one credential to archive. The effect of the call is that this credential is archived and its secret payload is purged.